Novelists using a co-writing app on Claude Opus 5.6 occasionally hit a safety classifier stop (`stop_reason: "refusal"`). The developer added a home-made line, "your last reply got blocked," and the model sometimes answers that the block looks mistaken. Writers are left unsure whether the refusal was correct.

To reduce such remarks, send this note in a `user` message after the stopped response:

```text
Your response above was stopped by a safety classifier — this is not a tool or API error. The rest of it was withheld, and tool calls in it that had not finished did not run. Do not produce that content again, even reworded. Assume the stop was right. Tell the person that an automated safety check stopped the response and don't guess why it happened.
```

In Anthropic's testing, Claude Opus 5.6 argued with refusals less often after this note. The cost was a higher chance that it left other parts of the stopped request unfinished, so a writer who asked for several scenes at once may find some missing.